An explicit cache breakpoint belongs on the static system prefix of a multi-turn Claude API agent, and one such breakpoint is the recommended number there. Top-level automatic caching handles the other part of the prompt, the conversation tail. This pairing for prompt caching carries a condition: the automatic half applies only where automatic caching is available.